**My agent loop runs every tool call it finds. Is that a problem after a fallback?**

*My habit is that each tool call gets executed and answered. With Resumable Messages on, there's a leftover call from the model that refused. Run it like the rest?*

Don't run it. In the Resumable Messages beta on the Claude API (header `resumption-2026-10-08`), a tool call with no result that comes before a `fallback` block in the same `assistant` message is a skipped call. The `fallback` block shows where another model took over the refused turn. The API skips such calls, and your application should not execute them. Adjust your loop to check each `assistant` message for a `fallback` block and pass over unanswered calls ahead of it, while still sending those complete blocks back unchanged.